**Q: I'm new to this, so let me check my understanding. In the Claude Compliance API, a "remote session" is a Cowork session running in Anthropic's cloud? And how would I get a list of them?**

You have it right. The Claude Compliance API uses "remote sessions" for Cowork sessions that run in Anthropic-managed cloud environments. To list them, call:

```http
GET /v1/compliance/apps/sessions/remote
```

This endpoint, "List remote sessions", covers remote sessions across the organizations the key may read, so the key's read access sets the scope of the list. Local sessions have their own listing at `GET /v1/compliance/apps/sessions/local`, which is likewise scoped to the organizations the key may read.